**Porting a Ruby service to Go. How do federated login failures surface in each Anthropic SDK, and do I keep the request ID?**

You keep it in both. A failed Workload Identity Federation token exchange is reported as `WorkloadIdentityError`, or as the language's equivalent:

| SDK | Type |
| --- | --- |
| Ruby | `Anthropic::Credentials::WorkloadIdentityError` |
| Go | `error` |
| Java | `UnexpectedStatusCodeException` |
| C# | `WorkloadIdentityException` |
| PHP | `OAuthException` |

Each one gives the HTTP status and the error details from the response body. Every SDK except C# and PHP also gives the request ID, though its location varies: on the error, in the exception's response headers, or in the error's message.